**Can frequent messages stop a sandbox from expiring?**

Sending work to a Claude Managed Agents (beta) session on a schedule won't buy its sandbox more time. Even a session used on day 29 has its sandbox state preserved only through the 30 days that began when the sandbox was created. A resume after that point begins in a fresh sandbox, with no means of recovering the earlier files or installed tools. The safeguard is to move valuable results out of dependence on the sandbox ahead of the deadline: have the agent save them to outputs.